**How does the International Rescue Committee's Claude-built dashboard work at a clinic with no internet?**

The dashboard from the IRC's Burkina Faso pilot is an HTML file, which Kristy Crabtree, the IRC's global lead of technology for programs, described as "super light." It can be sent to a facility manager, who drags and drops the local facility's Excel file into it. No connectivity is needed. Crabtree told Anthropic that many of these settings lack connectivity, so the IRC can't build a dashboard that requires the internet. She also said that creating an HTML dashboard would normally have required engineers and been costly, so the IRC wouldn't have gone down that road.